**`managed.policies[].cli` is the wrong place for gateway login keys**

`managed.policies[].cli` is a block in the configuration of a Claude apps gateway, the self-hosted service between Claude Code clients and a model provider. It reaches only clients that are already connected to the gateway. For that reason the login keys `forceLoginMethod` and `forceLoginGatewayUrl` don't belong in it. They go in the managed settings file that an administrator pushes to developer machines via MDM or directly on disk.